The same co-working-space concierge ships to customers on several platforms, always with Claude Sonnet 5.6. Its room-booking tools come from a remote server whose tool list changes now and then, and long chats sometimes break with a 400 afterwards.

Claude Opus 5.6, Claude Sonnet 5.6, Claude Fable 5.2 and Claude Mythos 5.2 treat such a change as a history edit. For the beta MCP connector, which lets Claude call a remote MCP server's tools from the Messages API, the remedy depends on the platform.

On the Claude API and Claude Models on Google Cloud (Anthropic managed), send beta `mcp-client-2026-09-15` on every request and pass assistant messages back unchanged, `mcp_tool_listing` blocks included.

Elsewhere, set `thinking.block_binding.prefix_mismatch_behavior: "drop_block"`. This drops the affected thinking blocks, and it requires beta `thinking-binding-controls-2026-08-01`, where the platform offers it.